**Claude Tag sessions compared with Claude Code on the web**

A session in Claude Tag, the Slack app where people tag `@Claude` with tasks, works the way a Claude Code on the web session does. Its starting material is a fresh clone of the repository, not the files on the requester's machine. Any `CLAUDE.md` files and skills that were checked into that repository apply in the Slack session just as they would in a web session.